A reusable agent definition in Claude Managed Agents should not contain secrets, which is why connecting an agent to a service like GitHub, Linear or Asana is configured in two halves. OAuth credentials go into a vault. The agent itself only lists the servers it connects to, in an array named `mcp_servers` that offers nowhere to put authentication. The servers exposing these third-party capabilities in a standardized way are MCP servers, short for Model Context Protocol.